**Q: Our servers are still on Python 3.9. Is that good enough for Anthropic's Python SDK?**

No. The Anthropic SDK for Python, the `anthropic` package on PyPI that lets Python applications use the Claude API, requires Python 3.10 or later. Python 3.9 falls below that minimum, so those servers need to move to at least Python 3.10 before they meet the requirement. The requirement is a floor rather than a single pinned version, so newer Python releases satisfy it too. Once the environment runs a qualifying interpreter, install the SDK there:

```sh
pip install anthropic
```